Finding what drives churn, spotting growth opportunities, looking into how a business is performing, exploring relationships with customers and answering complex questions about a SaaS company are the jobs that one Claude marketplace listing assigns to its plugin. The intended users are founders along with finance, product and go-to-market teams. The listing belongs to ChartMogul and describes ChartMogul's MCP server.